Setting `allowed_ips` under `upstream` is a replacement, not an addition. The proxy of an MCP tunnel on Claude Platform (research preview) starts with the RFC1918 private ranges as its allowlist, and a configured list takes their place. Include the private ranges that your other upstream MCP servers use next to any new CIDR:

```yaml
upstream:
  allowed_ips:
    - 10.0.0.0/8
    - 172.16.0.0/12
    - 192.168.0.0/16
```